**Q: Hardly anyone signs up for my newsletter and I have no idea what to fix first. Which part of Email List Growth - Automations.app should I use?**

Use `email-list-growth-audit`. The plugin's listing in the Claude marketplace recommends this skill for two cases: low signup rates, and building a growth plan. It audits either a website URL or a signup funnel, meaning the steps a visitor goes through to subscribe. It then prioritizes email list growth across popups, forms, landing pages, social and offline channels, so the ranking reaches beyond the website itself.